While reviewing a design, a tech lead notices two ways for clients to learn about the same server: a published file on the web and a call inside the protocol. He proposes treating one as obsolete.

Neither is, according to SEP-2575 ("Make MCP Stateless", created 2025-06-18, status Final), which acknowledges the overlap and intentionally retains both for the Model Context Protocol (MCP). The `server/discover` RPC offers a unified interface that works consistently across the HTTP and STDIO transports. The MCP Server Card proposal (SEP-2127), a `.well-known/mcp.json` document, is well suited to HTTP because it needs no auth and can be cached and indexed. A client that connects over both transports fits `server/discover`, while HTTP-based discovery fits the Server Card. Where applicable, the two should be aligned on content.